**In curl, do I embed the whole agent definition in the deployment body?**

*First time calling Claude Managed Agents without an SDK. I already have agent and environment IDs in shell variables.*

Passing the IDs as strings works. Post JSON to `https://api.anthropic.com/v1/deployments` with four headers, including the beta one:

```bash
curl -fsSL https://api.anthropic.com/v1/deployments \
  -H "x-api-key: $ANTHROPIC_API_KEY" \
  -H "anthropic-version: 2026-10-21" \
  -H "anthropic-beta: managed-agents-2026-04-01" \
  -H "content-type: application/json" \
  -d @- <<EOF
{
  "name": "Nightly triage",
  "agent": "$AGENT_ID",
  "environment_id": "$ENVIRONMENT_ID",
  "async_tools": {"type": "enabled"},
  "initial_events": [
    {"type": "user.message", "content": [{"type": "text", "text": "Triage new tickets."}]}
  ],
  "schedule": {"type": "cron", "expression": "0 20 * * *", "timezone": "America/New_York"}
}
EOF
```

That request creates a scheduled deployment, which starts a new session on every cron firing.